`CLAUDE_CODE_SUBAGENT_EFFORT` is a Claude Code environment variable that sets the default effort level for subagents and workflow agents. It takes one of five values: `low`, `medium`, `high`, `xhigh`, or `max`. Forks, forked skills, and teammates are outside its reach. The variable requires Claude Code v2.1.315 or later.

```bash
export CLAUDE_CODE_SUBAGENT_EFFORT=low
claude
```